An outage of the key management service that holds a customer-managed key (CMEK) leaves a Claude Platform workspace's already stored data unchanged. New records are treated differently: any that Anthropic can't encrypt during the outage aren't kept. The CMEK is the key you maintain in AWS KMS, Google Cloud KMS, or Azure Key Vault for Anthropic to encrypt your data with, and access to it comes through Enterprise Frontier Safeguards (in beta) or Enterprise Data Controls.